A network engineer named Tunde wonders whether his traffic rules will miss a build server that sessions reach by bare address on port 8080 without encryption.

With Claude Code's self-hosted Agent Proxy, that traffic is covered by the request hook, the executable named `request` that can block or answer a request before Anthropic checks it. The proxy runs the hook on requests to hosts other than `api.anthropic.com`, on any port, IPv4 addresses included, and on plain HTTP requests too. It decrypts every connection that the hook covers, so encrypted traffic reaches the hook as well.

One detail matters for Tunde's unusual ports. On a port other than 443, a tunnel counts as plain HTTP unless the client opens it with a TLS handshake. Requests to `api.anthropic.com` do not go to the hook.